The release bot at a game studio posts a chat message after each plugin upload. It says "live" every time, though employees sometimes still get the older build. The bot also keeps all its identifiers in one unlabeled column.

The plugin object in the Plugins API, which is for Claude Enterprise organizations only, carries what the bot needs. `served_version_id` names the version members are served, and `latest_version_id` names the newest version. When the two differ, the newest build is not the one members receive. `served_version_pinned` reads `false` until the plugin is pinned and `true` from then on. A pin always holds back your own uploads, so a new upload does not become served by itself.

Prefixes sort out the column. A plugin's `id` starts with `plugin_`, its `marketplace_id` starts with `marketplace_`, and both version IDs start with `pluginver_`.